**Q: I keep standing instructions for Claude Code subagents in a file and want to add a line or two on each run. Can I pass `--append-subagent-system-prompt-file` for the file and `--append-subagent-system-prompt` for the extra text?**

Those two flags can't share one `claude` invocation. With both present, Claude Code exits with code 1 instead of starting the session and prints:

```text
Error: Cannot use both --append-subagent-system-prompt and --append-subagent-system-prompt-file. Please use only one.
```

Keep one form of the flag and drop the other. For your case, a fixed prompt file plus per-run text, merge the extra text into the file before you launch, then pass only `--append-subagent-system-prompt-file`.